An operations lead builds an unmarked PowerPoint deck and embeds a table from a restricted Excel workbook. He supposes the workbook's restriction travels with the table and will keep Claude out of the deck.

Sensitivity label blocking, in beta for Claude Enterprise plans, doesn't look that deep. The feature stops Claude from working with content that has chosen Microsoft Purview sensitivity labels, and it checks only a document's own label. Linked or embedded content inside the document isn't checked, so the workbook's label doesn't get the deck blocked. To have the deck blocked, he applies a label from the organization's blocked list to the deck itself, then allows a few minutes before testing, since Microsoft records new labels on its own schedule.

Content that Claude creates is also outside the check. Label blocking doesn't check new files and emails that Claude makes.